The `model` field in the response is where to verify which model served an eval's requests for a Claude-powered app. Run a single smoke case, a quick trial of one eval case, and read `model` from what comes back instead of from the configuration. The check matters because silent server-side substitution invalidates every comparison between eval runs, so it belongs before the first round of hill-climbing on the eval.